`audience` is an optional field of the `Annotations` type in the Model Context Protocol (MCP) 2026-07-28 schema, the type that clients can use to inform how objects are used or displayed. Declared as `audience?: Role[]`, it describes who the intended audience of an object or piece of data is. The array may include several entries when the content is useful to more than one audience.

```json
{ "audience": ["user", "assistant"] }
```